**Token revocation triggers for `billing:attribution` connections**

Tokens of a `billing:attribution` connection in Claude Platform OAuth (beta) are revoked, the current access token among them, after events such as these:

- The customer or the app unlinks.
- The workspace that the tokens run in is archived.
- The app revokes one of the connection's tokens at the revocation endpoint.
- The customer approves a new authorization request with different scopes for the same user profile, and the app exchanges its code, so the new connection replaces the earlier one.